A flagged model switch in a diff report is not proof that the Claude API rejects the request. The migration diff script lacks a map of which Claude models read each other's thinking blocks, so it can flag the first switch, or a return carrying the other model's new blocks, that the API accepts. Its one allowance is a round trip via a model that runs no prefix check (recognized by Claude API ID) whose return restores the earlier `system` or `tools`. Use the migration probe to verify the other switch findings from `prefix_diff.py`.